**Q: How does the month-end checklist in Anthropic's close-management skill finish up? What happens on the last day?**

The last day is Close Day 5 (T+5), counted from T+1, the first business day after month-end. In the close-management skill, which belongs to the finance plugin of Anthropic's knowledge-work-plugins repository, the team posts any final adjustments from management review and finalizes the financial statements, the step the checklist calls the hard close. It locks the period in the ERP/GL (general ledger) system and distributes the financial reporting package to stakeholders. Two more tasks complete the day: updating forecasts and projections based on actual results, and conducting a close retrospective to identify process improvements.